**Why an MCP client does not decode or edit a cursor**

A string like `"eyJwYWdlIjogM30="` in a list response may tempt a developer to decode it, guess at its structure, or alter it to jump elsewhere in the results. A Model Context Protocol (MCP) client is not allowed to do any of these things with a pagination cursor. Specification version 2026-07-28 puts the requirement at the MUST level and names it treating cursors as opaque tokens.